**Q: Which Claude API webhook event is about a session hitting its budget, and what's in it?**

Look for `session.budget_reached`. In the Claude API's beta webhooks, that `type` value belongs to the object `BetaWebhookSessionBudgetReachedEventData`, which holds four string fields in addition to `type`: `session_id`, `organization_id`, `workspace_id` and `id`. With placeholder values, the event data looks like this:

```json
{
  "type": "session.budget_reached",
  "organization_id": "...",
  "session_id": "...",
  "workspace_id": "...",
  "id": "..."
}
```

Read `session_id` to find out which session the event concerns. The generic `id` field is deprecated in favor of the field named for the event's resource, which for a session event is `session_id`.